**Design note: a conditional status nudge for a Claude coding agent**

*Problem.* A coding agent on the Claude API may chain many tool calls without showing the user a word, and the person waiting has nothing to read in the meantime.

*Decision.* The harness counts tool-calling steps that display nothing and asks for an update only after several have passed in a row. A reminder sent under that condition arrives when it is needed and at no other time.

*Mechanism.* The request for an update is a turn-scoped system message, which is an instruction to Claude that lasts until the next user message. It is an ordinary entry in `messages`, with role `system` and a `clear_at` field. In Python:

```python
REMINDER = (
    "The user hasn't heard from you in a while: "
    "say in a few words what you're doing, then continue."
)
messages.append(
    {
        "role": "system",
        "content": REMINDER,
        "clear_at": "next_user_message",
    }
)
```

The loop uses beta features. Its requests send two beta headers: `mid-conversation-system-clear-at-2026-08-21` and `thinking-display-updates-2026-08-18`, the second of which enables progress updates in `thinking` blocks.

*History handling.* The harness never deletes a reminder after it has done its job. Every one stays in `messages`, which keeps the prompt cache matching and keeps later thinking blocks valid.

*Evidence.* Anthropic tested the reminder on Claude Opus 5.5. The share of coding tasks containing a long silent stretch fell by roughly half, and cost showed no measurable change. That result was measured on Claude Opus 5.5 specifically.